**Class rosters on the web, grades in a desktop program**

A school district keeps its rosters in a web portal and its grades in an old desktop gradebook. The developer's first design is two separate agents that hand off through a text file. One agent can do both jobs with the browser toolset and computer toolset, which are in beta in Anthropic's Python and TypeScript SDKs.

Each toolset is a class instance backed by a driver, the developer-supplied code that operates the browser or desktop. Pass both instances in the `tools` list of the tool runner, the SDK helper that runs the agentic loop:

```python
tools=[browser, desktop]
```

TypeScript uses `tools: [browser, desktop]`. Every call that comes back carries a `toolset_name`, either `browser` or `computer`. The tool runner reads that value and sends the call to the matching instance, so the developer writes no routing code.